Claude builds a finance dashboard from a request that has three parts. First, the user explains the business, for example freelance work, and says which metrics matter. Second, the user supplies the invoice data as an uploaded file, which may be incomplete or messy. Third, the user asks for a dashboard that supports smarter business decisions. A request might read: "I'm uploading my freelance invoices from this year. Create a dashboard that shows total income, breaks it down by month and ranks my clients by what they paid."